Malik maintains a repository with a TypeScript front end and a Python back end, and he needs one check that applies the right tool to each file. The `validate-commit.sh` hook script in the example `code-quality` Claude Code plugin (Anthropic's plugin-dev plugin, anthropics/claude-plugins-official) picks a linter by file extension. `CHANGED_FILES` holds the staged `.js`, `.ts` and `.py` files:

```bash
ISSUES=0

for file in $CHANGED_FILES; do
  case "$file" in
    *.js|*.ts)
      if ! npx eslint "$file" --quiet; then
        ISSUES=$((ISSUES + 1))
      fi
      ;;
    *.py)
      if ! python -m pylint "$file" --errors-only; then
        ISSUES=$((ISSUES + 1))
      fi
      ;;
  esac
done
```

JavaScript and TypeScript files go to ESLint with `--quiet`, and Python files go to Pylint with `--errors-only`. The `ISSUES` counter rises by one for each file whose linter fails, so it counts failing files, not individual errors.